The `stream` parameter set to `true` causes an `invalid_request_error` on any Claude API request that also has `max_tokens: 0`. A prompt cache pre-warm is such a request: it runs prefill, writes the cache at the `cache_control` breakpoint and returns immediately with `content: []`. Send it without streaming, as in this Python SDK call, adding the same thinking and effort settings as real traffic.

```python
client.messages.create(
    model="claude-opus-5-6",
    max_tokens=0,
    system=[{
        "type": "text",
        "text": SYSTEM_PROMPT,
        "cache_control": {"type": "ephemeral"},
    }],
    messages=[{"role": "user", "content": "warmup"}],
)
```